**What can linger when removing the stack from Kubernetes**

Removing self-hosted Claude Managed Agents from a Kubernetes cluster takes some care beyond the Helm commands. Disks outlive their deleted volumes under a `Retain` reclaim policy and have to be removed by you. Automated sync from Argo CD or a similar tool must be disabled for good beforehand. Order also matters: sandboxes go first and charts second. Session sandboxes created by the dispatcher would otherwise be left unstopped and cut off from the network by `helm uninstall`.